Someone moving an external key creation call from `api.anthropic.com` to Claude Platform on AWS removes the Anthropic API key header and signs the request with AWS credentials. The line `-H "Authorization: Bearer $ANTHROPIC_API_KEY"` goes away, and the curl command for the beta Create External Key endpoint gains these options:

```bash
--aws-sigv4 "aws:amz:$AWS_REGION:aws-external-anthropic" \
--user "$AWS_ACCESS_KEY_ID:$AWS_SECRET_ACCESS_KEY"
```

The access key ID and secret access key are passed as one colon-joined value. The scheme that these options apply is AWS Signature Version 4, often shortened to SigV4.